data-room-builder is the skill in the Juniper Square plugin for Claude that builds a Juniper Square offering data room, or adds to one, from the GP's (general partner's) own files. It reads the PPM (private placement memorandum) or teaser for the deal terms and lays out the folders. Each file is then uploaded with NDA, watermark and download settings.